A state object is the record that client-side fallback uses to remember which model answered. Client-side fallback is in beta on Claude Platform and works as SDK middleware that retries refused requests on listed models. The developer passes one and the same state object with each request in a conversation. If the object is left out, nothing records the answering model, and each turn is sent to the first model again.